Scanning that continues while code changes was the subject of an entry in Anthropic's Claude changelog dated October 21, 2026 and labeled Beta. The entry described a product that follows repositories, keeps track of its findings until they are fixed, and links to other tools through an API and through MCP. That product is Claude Security, which the changelog listed under the Security department and the Enterprise account type.